**Q: Lighthouse accuracy and volume numbers?**

Anthropic's April 8, 2026 article reports results from one large health system. There, Carta Healthcare's Lighthouse processed over 22,000 surgical cases annually across 14 hospitals, and inter-rater reliability reached 98-99%. The article calls inter-rater reliability the industry's standard measure of abstraction accuracy. Lighthouse is a platform that uses Claude for clinical data abstraction, the work of turning patient records into data ready for clinical registries. These figures describe that single health system and not all of the more than 125 hospitals that Carta Healthcare supported at the time.